So that a founder has something to look at while the build sheet and remaining files are still being written, one file is produced ahead of the rest. The trigger is the founder's approval of the brief, which is the agent design read back after the interview. At that moment Anthropic's launch-your-agent skill, which builds Claude Managed Agents from inside Claude Code, tells Claude to generate and open `agent-overview.html` without delay.